Holding the key yourself while Anthropic does the encrypting is possible for certain data that Claude stores. The key originates in the customer's own cloud key service, which may be AWS KMS, Google Cloud KMS, or Azure Key Vault, and control of it remains with the customer. Anthropic applies it to certain data at rest. Anthropic calls this feature customer-managed encryption keys, abbreviated CMEK.